**Matching a quote to one of several documents**

A customer asks whether a broken blender can be returned or is covered, and the app gives Claude two documents with citations enabled. The answer includes quotes from both, so the app must tell which quote belongs to which document. The Claude API numbers documents by their position in the request, starting from 0. With the returns policy first, it is 0 and the warranty is 1; moving the documents changes the numbers. Each citation reports this number in `document_index`.